**Q: I'm new to Claude Code and my company gave me an Enterprise seat. Do I need to watch how many tokens I burn? What happens if I use too much?**

Generally you don't need to think about tokens until you reach a limit. When you sign in to Claude Code with a Claude Enterprise seat, either through Claude Desktop or by running `/login` in the terminal, you draw from a pool of usage that is included in your organization's plan. That pool resets on a rolling window. If you use it up, Claude Code displays a "limit reached, resets at *time*" message, where the time tells you when the reset happens.